**Q: Admin here. Our managed `PostToolUse` hook in Claude Code logs tool calls, but refused calls have vanished from the log. Bug?**

It was a deliberate change. Claude Code 2.1.328 (November 19, 2026) changed managed `PostToolUse` hooks to no longer fire for calls that were refused before they ran. For such a call the hook does nothing: there is no log entry, rewrite, block or stop there.

The `PostToolBatch` hook is a partial alternative with two limits. It gets most of those refused calls, which means not all of them, and the ones it gets are not marked as refused. A log built on `PostToolBatch` therefore can't count on complete coverage or on a refusal marker.